**Puzzle page: name the cloud platform from its effort list**

Effort is the Claude parameter that trades response thoroughness for token efficiency. Cloud platforms list it per API: the Messages API, and in some cases Managed Agents. Identify the platform behind each clue.

**Clue 1.** My two APIs list different models, and no other cloud platform can say that.
*Amazon Bedrock*, with 11 models for the Messages API against 17 for Managed Agents.

**Clue 2.** I list Managed Agents, both of my APIs match, and my count is 15.
*Claude Platform on AWS.*

**Clue 3.** I am the remaining platform with Managed Agents, and my two identical lists hold 18 models each.
*Claude Models on Google Cloud (Anthropic managed).* Clues 1 to 3 cover every cloud platform that lists effort for Managed Agents.

**Clue 4.** My Messages API list has 17 models, among them Claude Mythos 5.2 and Claude Mythos 5.1.
*Amazon Bedrock (bedrock-runtime).* Managed Agents on Amazon Bedrock names the same Mythos pair.

**Clue 5.** Among the Bedrock lists, I am the one with Claude Mythos 5.1 and Claude Mythos 5.
*The Messages API on Amazon Bedrock.*

**Clue 6.** My Messages API list is the shortest, at 7 models.
*Microsoft Foundry (hosted on Azure).*

**Clue 7.** My Messages API list has 18 models. Is that enough to identify me?
*No.* Both Claude Models on Google Cloud offerings and Microsoft Foundry (hosted on Anthropic) share that count.